**`ant --base-url` isn't redirecting my Google Cloud calls**

*I pointed `--base-url` at another host and hoped to feed `ant` my own token. Neither seems to work with Claude Models on Google Cloud (Anthropic managed). What am I missing?*

Neither is supported that way. When the `ant` CLI talks to Claude Models on Google Cloud (Anthropic managed), its token always comes from Application Default Credentials (ADC). It accepts no token provider, no credentials object, and no setting to skip authentication, so configure ADC, for example with `gcloud auth application-default login`.

The CLI, like the SDK client, doesn't send these requests to `--base-url` or `ANTHROPIC_BASE_URL`. The flag for this platform is `--google-cloud-base-url`. Setting that base URL alone doesn't select the platform: the project, workspace ID, or location must be set.